**Why an MCP server shouldn't copy its API endpoint by endpoint**

People ask Claude for outcomes such as "Find a room for six people at 10 a.m.", and a request like that touches more than one API endpoint. If a room booking MCP server exposed each endpoint as its own tool, Claude would need two tool calls: one to list rooms and one to list the day's bookings. Grouping the endpoints by what people ask for fixes this. A single `find_available_rooms` tool makes both API requests itself. The rule to follow is one tool for each task, not one for each endpoint.